Entering a phase and leaving a phase each produce an event for a workflow run in the Claude Managed Agents beta, provided that the session's agent has dynamic workflows on. Entry is `workflow_run.phase_started`, which includes `workflow_run_id` and `workflow_run_phase_id`. Exit is `workflow_run.phase_ended`, which repeats those two fields and also includes `phase_started_id`. SDK spellings differ: Java has `workflowRunPhaseId` and `phaseStartedId`, PHP has `workflowRunPhaseID` and `phaseStartedID`, and C# and Go have `WorkflowRunPhaseID` and `PhaseStartedID`.